Denise is an organization owner for a state transportation department that uses Claude for government. Her traffic engineers need a larger allowance and more models than the staff who answer permit questions, and she has been tracking who should get what in a spreadsheet.

The feature built for this is the seat tier. A seat tier bundles two things: which Claude models a user may access, and how much that user may spend in a given period. Every user sits on exactly one tier or is unassigned, so Denise cannot give an engineer one tier for its models and a second tier for its spending. Each person's single tier has to cover both. She finds the tiers available to her organization at **People > Tiers** in the organization admin portal.